`insert` error handling in the Claude API memory tool covers a missing file and a bad line number. The command adds text after line `insert_line`, and your application validates the request before editing. The first recommended string below is for a file that does not exist. The second is for an out-of-range position, with `{n_lines}` standing for the number of lines in the file.

```text
Error: The path {path} does not exist
Error: Invalid `insert_line` parameter: {insert_line}. It should be within the range of lines of the file: [0, {n_lines}]
```